A forecasting analyst needs a cohort dashboard, but the engineering queue is long and she doesn't write SQL. At Anthropic, according to Alice Fong's May 2026 article, analysts on the finance and strategy team build interactive forecasting and cohort dashboards themselves from a prompt in Claude Cowork, with no SQL or engineering involvement needed. The same team has a daily revenue and metrics digest that lands in leadership's Slack at 7 am. Fong notes that her colleagues across Anthropic's finance organization use many of the skills now packaged into Claude Cowork plugins for financial services, and she gives these as examples of how the CFO organization uses Claude Cowork.